A team that wants the same workflow in claude.ai, the Claude API and Claude Code has to set it up three times. It uploads a zip file to claude.ai, uploads through the Skills API (`/v1/skills`) for API use, and places a directory on the filesystem for Claude Code. Neither upload carries over to the other product, and the Claude Code copy is independent of the two. This is the cross-surface limitation of custom Agent Skills: nothing syncs automatically.